**Q: I'm testing a prompt that has Claude write small code snippets. Reading each output by hand to see if it's even usable is killing me. Is there an automated way?**

Yes, add code-based grading to your prompt evaluation. A prompt evaluation runs your prompt against a set of test cases and scores the results. Code-based grading means ordinary program code inspects each of Claude's outputs and checks two things: whether it follows the correct format and whether its syntax is valid. It works as an additional layer of validation on top of the rest of your evaluation. The technique is especially useful when you ask Claude to produce code, JSON, or regular expressions, since each of those can be handed to a parser to see whether it holds up.